A streamed report from Claude that stops because it used up its output limit may still be continued, under two conditions. The Messages API request must have enabled the feature that makes responses resumable, and the stream's `message_delta` event must contain a resumption token. In this situation the stream closes with a stop reason on reaching `max_tokens`, and the client checks for the token and resumes the stream if it is there. The feature is called Resumable Messages, and it is in beta.